**Developers keep asking me to enable GitHub and network access now that we're on Claude's unified HIPAA configuration. Cloud sessions are covered, so is this safe to approve?**

Review your organization's own network policy before you approve either one. Network access and the GitHub integration can both open an outbound path from Claude Code cloud sessions, and your Business Associate Agreement (BAA) with Anthropic doesn't cover data that leaves through them.

Cloud sessions themselves are covered under this Enterprise plan setting once an Owner has them on, but that coverage doesn't extend to these two features. Keep protected health information (PHI) out of network access and the GitHub integration even after an Owner turns them on.